**Q: Zoom account ID env var. What's it for, and where do I get it?**

The variable is `ZOOM_ACCOUNT_ID`, and it is used for Zoom Server-to-Server OAuth flows. That mapping comes from the "Cross-Product Environment Variables (Hub)" file in the Zoom plugin, a partner-built Claude plugin in the anthropics/knowledge-work-plugins repository. The hub lists common `.env` keys and where each value lives.

For this key, it points you to Zoom Marketplace, under the Server-to-Server OAuth app credentials. Copy the value from there into your `.env` file:

```
ZOOM_ACCOUNT_ID=your_account_id
```

Server-to-Server OAuth flows are the only typical use that the hub lists for `ZOOM_ACCOUNT_ID`.